**Q: Google OAuth with Vertex AI in Claude Desktop on 3P: what are the key names?**

Four keys configure it in Claude Desktop on 3P (third-party), and they share the prefix `inferenceVertexOAuth`:

- `inferenceVertexOAuthClientId` is shown as Google OAuth client ID.
- `inferenceVertexOAuthClientSecret` is shown as Google OAuth client secret.
- `inferenceVertexOAuthScopes` is shown as Google OAuth scopes.
- `inferenceVertexOAuthLoginHint` is shown as Google OAuth login hint.

Note the spelling `OAuth`, with a capital O and a capital A. All four are in the Connection category and carry the Admin Console badge, including the client secret. You can also deliver them by MDM profile, local configuration file or bootstrap server, unless a label in a key's entry says otherwise.